**`client.beta.sessions.events.send`**

`client.beta.sessions.events.send` is the beta method in the Anthropic Python SDK that delivers events to a Claude Managed Agents session. Its first argument is the session ID, and `events` is a list of event objects. An event of type `user.message` carries the task as a `content` list of text blocks. Once that event is sent, the agent starts working immediately.

```python
client.beta.sessions.events.send(
    session.id,
    events=[{"type": "user.message", "content": [{"type": "text", "text": question}]}],
)
```